A developer of a warehouse inventory agent upgraded to a newer Claude model and cleaned the system prompt of leftover instructions. The agent still checks stock levels twice on every question. Searching the project, he finds "verify twice" inside the description of the stock lookup tool and a mandatory step-by-step procedure in one of the agent's skills.

Stale patterns, meaning text written to compensate for an older model, tend to appear in tool descriptions and skills as well as in prompts. Both are worth auditing against the Claude model currently in use.

He should review each tool description and skill for the same things that a prompt audit targets: "verify twice," "be maximally thorough," mandatory procedures, hand-rolled reasoning scratchpads and contradictory rules. In Anthropic's evaluation on Claude Opus 5, over-obeyed instructions cost money, while contradictions and scratchpads cost accuracy.